To see what each user did on a particular day, the Claude API's organization analytics reference provides an operation that reports per-user activity for that day. Its responses use cursor-based pagination. The operation is named List User Activity, and it is requested with the HTTP GET method at this path:

```
GET /v1/organizations/analytics/users
```